**Two analysts pulled totals for the same cost code from the Usage and Cost Analytics API and landed $50 apart. Could both be correct?**

They can, if they ran different report types. A report by project tag counts project tags only, so a tagged chat that sits outside every project shows up under no value. A report with chat and session tags adds that chat to the tag's total.

Suppose a project tagged `cost_code` = `CC-4410` costs $200 USD, and a chat outside it with the same tag costs $50 USD. The project tag report gives `CC-4410` $200 USD and lists the other $50 with no value. The report with chat and session tags gives it $250 USD. Reports with chat and session tags are in beta for eligible Claude Enterprise organizations.